If Claude Code refuses file-tool writes outside your working directories and you never enabled such a restriction, an unreadable `permissions` object in your organization's managed settings is one possible cause. While Claude Code can't read that object, the write block is on. With the object readable and no settings file turning the block on, those writes follow your permission mode. The block belongs to `permissions.blockWritesOutsideWorkingDirectories`, which is unset by default and requires Claude Code v2.1.314 or later.